A student is building a chat app in which users mention files by typing something like "@report.pdf". His first attempt hardcodes the file names for the suggestion dropdown, and the list goes stale whenever a document is added on the server.

The Claude Academy MCP example application handles the same need with an MCP (Model Context Protocol) resource, which is data that an MCP server exposes for a client to read. When a user references a document such as "@report.pdf", the code needs a list of document names for autocomplete. To get it, the MCP client reads the resource `docs://documents` from the MCP server and returns the document names to the application code. Following that design, the student drops the hardcoded list, reads `docs://documents` through his MCP client, and fills the dropdown with the names that come back.